The developer of a language-tutoring app notices that long lessons sometimes get reprocessed from the beginning. It happens after the app touches up the wording of a tool description between turns.

Prompt caching on the Claude API explains the symptom. It reuses the already processed beginning of a request, called the prefix, and hashes that prefix in a fixed order: `tools` first, `system` second, `messages` last. A hit happens only when the prefix is identical, byte for byte, to a recent request up to the cache breakpoint, the marker where the cached portion ends. An edit to `tools` sits ahead of everything else and invalidates the cache for the entire conversation.

The tutor should leave `tools`, `system` and earlier messages exactly as sent. On supported models such as `claude-opus-5-6`, new instructions can be appended as a `role: "system"` message at the end of `messages`.